On her second day, a new account executive asks for a prospecting email in the company's style. Nobody has given her the style rules, and nothing is saved in her folder.

The brand-voice-enforcement skill in Tribe AI's Brand Voice plugin for Claude Cowork anticipates this. When neither the session nor the local guidelines file supplies brand guidelines, the skill has Claude say "I couldn't find your brand guidelines" and offer three ways forward:

- Run `/brand-voice:discover-brand` to find brand materials across her platforms.
- Run `/brand-voice:generate-guidelines` to create guidelines from documents or transcripts.
- Paste guidelines directly into the chat or point Claude to a file.

The skill instructs Claude to wait for the user to provide guidelines before proceeding, since its whole task is applying existing guidelines. The email therefore comes after she picks a route, for example by pasting the style guide a colleague sends her.